**Our prompts are huge. Can I cap how much text lands in each span that the Claude API exports to our collector? I set `max_content_bytes` but I'm still on `metadata_only`.**

That is the right field, but it isn't in effect yet. On a Claude API telemetry destination, `traces.max_content_bytes` is the most bytes of content that one exported span can contain. Content means model prompts and responses, and tool inputs and outputs. The API shortens longer content to this size before delivering the span. With `null`, only the API's maximum applies.

In `metadata_only` mode spans carry no such content, and the destination keeps your value. It applies once `content_mode` is `content`. Organizations with a data-handling restriction, such as under HIPAA, can't choose `content`.